**Q: I've practiced US trademark law for years but rarely touch Europe. How does the claude-for-legal clearance skill describe the EU approach, and where does it part ways with our multi-factor tests?**

Anthropic's `/ip-legal:clearance` skill describes the EU standard under Art. 8(1)(b) EUTMR as global appreciation: all relevant factors are assessed holistically, through the eyes of the average consumer. It lists four key differences from US tests such as *du Pont*, *Polaroid* and *Sleekcraft*.

First, phonetic similarity gets greater weight. Second, translation equivalents, meaning the mark translated into EU languages, are considered as standard. Third, the EU recognizes "likelihood of association" beyond confusion about source. Fourth, the distinctiveness of the earlier mark carries more weight. Because of such differences, the skill tells Claude that the US and EU assess confusion differently and that it must not apply the wrong framework.